**Scheduled job in Slack still doesn't have the new connection. Fix?**

Edit the schedule, or recreate it. That's the remedy when a Claude Tag (Claude in Slack) scheduled job is missing a connection your admin added. It differs from the fix for an ordinary conversation, where you can ask Claude to use the service by name or start a new thread. To check that the channel itself has the connection, ask `@Claude what can you access from this channel?` in a new thread and look for it in the list.